### Does a paused script wait indefinitely?

*Our report generator can run ten minutes. I figured Claude's code simply sits paused until I post the result, however long that is.*

It gives up much sooner. With programmatic tool calling on the Claude API, where Claude's code in the code execution container (version `code_execution_20260120` or later) calls your tools, a pending call waits about 4 minutes for its `tool_result`. Past that point, a `TimeoutError` is raised inside the running code.

A ten-minute job won't fit in that window. Two measures help. Implement a timeout around your own tool execution, so that your side answers before the pending call expires. Also consider dividing the report into smaller chunks, such as one call per section, so that no single call runs that long.